**I listed my agents through Terraform and one shows `version = 1` while another shows `version = 4`. I take it the first has never been modified and the second has. Have I got that right?**

That reading is correct. In the `anthropic_beta_agents` data source of the Anthropic Terraform provider (public beta), `version` is a read-only Number holding the agent's current version. It starts at 1 and increments when the agent is modified. A Claude Managed Agents agent at version 1 is still on its starting version, and a higher number shows that it has been changed.

```hcl
data "anthropic_beta_agents" "all" {}

output "versions" {
  value = { for a in data.anthropic_beta_agents.all.items : a.id => a.version }
}
```